Rafael administers Claude Enterprise for a retailer that hires new planners every month. Each one gets a reminder email to link their work account so Claude can reach the team's tools, and many never do.

Enterprise-managed authorization (EMA) addresses this. By default each member connects their own account to a connector, Claude's link to another application. With EMA, the organization provisions access centrally through its identity provider (IdP). Once a connector is enabled, everyone in scope receives it automatically on first login, with permissions inherited from their existing IdP groups and roles. There is a limit: EMA is available only for connectors whose provider has built support for it. Rafael should check each connector on his list, along with his identity provider, in the article "Authorize MCP connectors for your entire organization," and keep the reminder for connectors that still go through the member gate.